**Resumable Messages: status, header and model list**

Resumable Messages is a Claude API feature in beta, and its beta header is `resumption-2026-10-08`. Fourteen models support it:

- Fable: `claude-fable-5-2`, `claude-fable-5-1`, `claude-fable-5`
- Mythos: `claude-mythos-5-2`, `claude-mythos-5-1`, `claude-mythos-5`
- Opus: `claude-opus-5-6`, `claude-opus-5-5`, `claude-opus-5`, `claude-opus-4-8`
- Sonnet: `claude-sonnet-5-6`, `claude-sonnet-5-5`, `claude-sonnet-5`
- Haiku: `claude-haiku-5-5`

With the feature enabled, a turn that Claude refuses might be taken over by another model.